Two colleagues on a game studio's tools team want Claude Code to explain its reasoning as it edits. Neither remembers what the option is called, and both would rather browse a list than type a name. Marek works in the terminal, and Joy works in VS Code.

What they want is an output style, a set of instructions for Claude's role, tone, and response format across a session. The built-in Explanatory style adds short explanations of coding choices, and both of them can find it in a menu.

Marek runs `/config` in the terminal and selects **Output style**. Joy types `/` in the VS Code extension to open the command menu and selects **Output styles**. Her list includes custom styles too, and it requires Claude Code v2.1.257 or later. Either menu saves the selection to `.claude/settings.local.json`.